**Q: Python, Claude Agent SDK. I want once / always / no buttons on my approval prompt. How do I wire up "always"?**

Filter `context.suggestions`, the ready-made `PermissionUpdate` entries passed to your `can_use_tool` callback, down to those with the `localSettings` destination, and return them in `updated_permissions`. This code requires `claude-agent-sdk` 0.1.80 or later.

```python
async def can_use_tool(tool_name, input_data, context):
    choice = await ask_user(f"Allow {tool_name}?", ["once", "always", "no"])

    if choice == "always":
        persist = [
            s for s in context.suggestions if s.destination == "localSettings"
        ]
        return PermissionResultAllow(
            updated_input=input_data, updated_permissions=persist
        )
    if choice == "once":
        return PermissionResultAllow(updated_input=input_data)
    return PermissionResultDeny(message="User declined")
```

Replace `ask_user` with your own prompt UI. The `localSettings` destination writes the rule to `.claude/settings.local.json`, so future sessions skip the prompt for matching calls.